Before assembling her first client presentation, an associate wants to know which building blocks a typical slide is made of, so she can recognize them in the template she was given. The `formatting-standards.md` reference in the pitch-deck skill of the Pitch Agent plugin, published in Anthropic's anthropics/financial-services repository, names five common elements: header sections with titles and subtitles, content boxes with label sidebars, tables for structured data, charts for visual data representation, and footnote bars at the bottom of the slide. The reference notes that layouts vary with content requirements and template design, and it says the specific layout should follow the template provided. She uses the list to identify the parts of each slide and lets her template decide where they sit.